A logistics analyst wanted Claude to draw delivery volumes on a map and to use a web font in a diagram. Her company limits which hosts Claude may reach, and she asked the administrator what had to be opened.

For third-party (3P) deployments, Claude Desktop v20.3155.1 (2026-12-24) changed the charts and diagrams that Claude draws. They can load libraries, maps, and fonts from five sites: cdnjs, jsDelivr, unpkg, esm.sh, and Google Fonts. The condition is the setting `allowedEgressHosts`, the administrator's list of reachable hosts. It must be `*`, or it must list those sites. The company kept a named list instead of `*`, so the administrator added the sites to `allowedEgressHosts` to let the analyst's charts load what they needed.